Claude's streaming refusals originate with safety classifiers, which check a response as it streams and can stop it for a possible policy violation. The stream then ends as a refusal, sometimes after part of the text has been shown. Four kinds of app are affected: those that show text as it arrives, those that act on partial output such as a tool call, those that continue a conversation after a stream stopped early, and those that follow the events of a Managed Agents session (beta).